Verifying a record is a different job from reading it. On Claude Platform, you read `anthropic_access` events in the Compliance API Activity Feed to learn that Anthropic personnel viewed your data. When you want to verify those Access Transparency events themselves, rather than just see them or look up their reason, you use the transparency log.